**`url` and `enabled_events`: where events go and which ones**

`url` sets the destination for a Claude API organization webhook endpoint (beta header `webhooks-2026-10-07`), and `enabled_events` is the array of strings that picks the event types it receives. The `url` must be HTTPS on port 443 with a public domain name, and an IP address isn't allowed. A create request must list at least one event type. These values meet both rules:

```json
{
  "url": "https://example.com/anthropic-webhooks",
  "enabled_events": ["external_key.failed"]
}
```